# Claude apps gateways on publicly numbered internal networks

Claude Code's `/login` ordinarily applies a private-address rule to a Claude apps gateway, the self-hosted SSO service in front of an organization's model provider: a gateway on a private address is accepted and one on a public address is refused. Some organizations can't satisfy that rule, because their internal network uses a public IPv4 block that they own, for example a carrier's address space or a legacy `/8`. The `gatewayInternalNetworks` managed setting lists such blocks. Developer machines need Claude Code v2.1.268 or later, since older versions ignore the key and keep the private-address rule.

Given a valid list, a gateway inside a listed block must pass three tests at `/login`:

1. All addresses that its hostname resolves to fall within that single block. Any record outside it, even a private or IPv6 address, leads to refusal.
2. The developer's machine connects from an address in the same block.
3. The connection is direct.

After all three succeed, the trust prompt gains a line that names the machine's address, the gateway's address and the declared block holding both.

Gateways elsewhere are unaffected. Private-address gateways still accept sign-in, and a public gateway outside every listed block is still refused.

The setting has firm limits. It doesn't make internet exposure safe, because a trusted gateway can push settings that run commands on developer machines. A declared block also restricts who can sign in without proving a machine's location. Anyone inside a block shared with other tenants, such as a cloud provider's public range, passes the identical check, so list only address space under your organization's control.